**Your own CA**, the certificate option in which you create a Claude Enterprise MCP tunnel's certificate authority (CA) and give it to the setup component, adds a step on Argo CD. Once the first sync is done, set `setup.skip: true` and sync again. If you leave that value out, later setup runs on Argo CD can give running pods a certificate that the tunnel doesn't trust. Move on when the pods are Ready.